**Who makes sure the check passed first?**

Consider an agent with two custom tools: one validates an order and takes minutes, the other charges for it. If the validation is answered with `"status": "running"`, the charge call may come from Claude while validation is still under way. Your code has to test whether validation passed and refuse to run the charge until it has. The same applies to deploys that need an approval. This duty comes with async tools on the Claude API, on any model that supports them.